The webinar "How the Claude Code team does code review," which Anthropic scheduled for November 18, 2026, was announced as showing how to turn past incidents and reverts into an eval. An eval is an evaluation used to test performance, and reverts are merged changes that were later undone. The stated purpose of building this eval is that it improves a team's reviewer over time.